A litigation paralegal at a furniture importer reads a law firm's reply mentioning a hearing that her team hadn't recorded. She assumes the tool that drafted the check-in email also keeps the case timeline current, and she is surprised to find it unchanged.

The `/oc-status` skill, from the litigation-legal plugin in Anthropic's claude-for-legal repository, reads a matter's `history.md` file for context but does not modify it. That file holds recent events, and the skill uses it to inform what to ask outside counsel, including the date of the last update cited in the email.

When outside counsel's response surfaces new events, they are logged with a different command:

```
/matter-update [slug]
```

She replaces `[slug]` with the matter's short name and records the hearing that way. Rewriting `history.md` is on the list of things `/oc-status` does not do.